`file_id` and base64 are the safe choices for a file whose URL might later serve different content. On Claude models with preserved thinking, the Claude API compares the bytes it fetched for a file sent by URL, so new content amounts to a change in an earlier message. That can invalidate the thinking after it, fail the prefix check and lead to a 400 error. Pick either format at the start of the conversation and use it from the first request.